At the start of a speed project on a birdwatching identification chat app, the developer put some eval questions in reserve and never ran the Claude API candidates on them. Now several setups are tied for fastest, and it is unclear what belongs in the last test. The final re-run of a measured latency search, a method for weighing many speed changes on an eval, has a fixed guest list. It takes the baseline (the current setup), both results (fastest at no more than today's cost per task, and fastest within the cost limit), and up to two ties for each result. All of them run in one fresh full pass. Since this project set tasks aside, the re-run uses those reserved questions. A third or fourth tie stays out, and the numbers from this pass are the ones reported.